**Restart behavior for changes that allow more accounts**

The **Block other accounts after a member signs in** switch and the **Allowed organizations** list are Enterprise Admin Console settings that decide which accounts Claude Desktop accepts. When a device gets a change to either setting that allows more accounts, the app applies it without a restart. Versions before Claude Desktop 6.28899.2 differ: standard Claude Desktop applies the change at its next start, and a user might need to quit and open the app twice.